**Claude Fable 5.2 as the next model in an existing conversation**

Claude Fable 5.2 can pick up a conversation that began on Claude Fable 5.1 or Claude Opus 5.5. Since it reads Claude Fable 5.1's thinking blocks, a move from `claude-fable-5-1` to `claude-fable-5-2` preserves the reasoning done so far. One condition can interrupt the handover: if `system`, `tools` or earlier messages were changed during that conversation, the request can fail the prefix check, which catches such edits, and return a 400 error.